After six years of running a platform group, a director of engineering wonders whether anyone at his level has given up the org chart and gone back to hands-on technical work. Ryan Law has. Law is Senior Principal Software Engineer at Grab and the speaker of "Back to Individual Contributor (IC)", a guest lecture listed on Anthropic's claude.com site for December 17, 2026. He moved from Head of Engineering at Grab back to an individual contributor (IC) role, meaning an engineering job without a team to manage. According to the listing, that move was not his first switch between the manager and IC tracks, so the director would hear from someone who has crossed over more than once. The listing adds that Law's views are his own and don't represent Anthropic.